**Beginner here. Could someone show a Python loop that tells Claude "be concise" right after a tool runs, without breaking the tool runner?**

Here is the pattern for the beta tool runner, where `runner` comes from `client.beta.messages.tool_runner(...)`:

```python
for message in runner:
    if message.stop_reason != "tool_use":
        continue

    tool_response = runner.generate_tool_call_response()
    if tool_response is not None:
        runner.append_messages(
            message,
            tool_response,
            {"role": "user", "content": "Please be concise."},
        )
```

`append_messages()` tells the runner that you are handling history, so it won't add this turn for you. That's why the assistant message and the tool result are passed ahead of the follow-up. Turns without a tool call never reach the append, which leaves state untouched and allows the loop to exit.